**Q: I'm about to write my first Claude Code mod. What do I actually build the UI out of? Is it raw strings printed to the terminal?**

You build it from elements. A Claude Code mod draws its interface by returning elements such as text, boxes, buttons, and fields. A few other elements format content for you, including Markdown, code, and diffs, so you don't have to style those by hand. Each element is created by calling it with props, and some hold nested content in `children`. The simplest example draws one unstyled line:

```javascript
Text({ children: ['Plain text'] })
```

A larger interface is several of these elements nested inside a container such as `Box`.